A developer prototyped a fitness app's support agents on her laptop, where alert emails pointed to a plain `http` address on `localhost`. For the shared deployment she drafted `http://cma.example.com/console` as the replacement.

That draft breaks two rules of self-hosted Claude Managed Agents. The setting is `console.url`, the address where people open the console on your server and the target of links in risk detection alerts. It must use `https`, and it must have no path. Plain `http` works only for `localhost` or a loopback address, which explains why the laptop value was fine.

The valid form switches the scheme and drops `/console`:

```yaml
console:
  url: https://cma.example.com
```

Its environment variable is `CMA_CONSOLE__URL`, but on Docker Compose and Kubernetes the value belongs in the settings file. She restarts the server after editing, keeping in mind that a restart fails any risk detection check that is running.